**Worked example: printing every event of a Claude API stream in Python**

This example uses the Claude Python SDK to look at what a streamed response is made of. In the code, `client` is the SDK client, `model` holds a model name, and `messages` is a conversation containing one user message: "Write a 1 sentence description of a fake database".

Streaming is switched on with one extra argument to `messages.create`, and the result is then iterated:

```python
stream = client.messages.create(
    model=model,
    max_tokens=1000,
    messages=messages,
    stream=True
)

for event in stream:
    print(event)
```

What the loop prints is raw event objects. The first is a `RawMessageStartEvent`, and the second is a `RawContentBlockStartEvent`. These match the first two steps of the sequence in which the Claude API sends stream events:

1. **MessageStart** announces that a new message is being sent.
2. **ContentBlockStart** opens a new content block, which is a unit that holds text, tool use, or other content.
3. **ContentBlockDelta** repeats, delivering the sentence about the fake database in pieces.
4. **ContentBlockStop** reports that the current content block has been completed.
5. **MessageDelta** reports that the current message is complete.
6. **MessageStop** marks the end of information about the current message.

The sequence is nested. Events whose names begin with "Message" describe the message as a whole and sit on the outside, one at the beginning and two at the end. Events whose names begin with "ContentBlock" sit in the middle and describe a block within that message.